A Claude user who looks in the sidebar for Customize will find that entry under a different name. When Anthropic merged the Skills, Connectors, and Plugins tabs into a single page, available on Free, Pro, Max, and Ultra plans, the Customize item changed as well. According to the Claude changelog, Customize became Plugins.